**Incident review (illustrative): a tutoring chat that lost its conversations after a pause**

*Summary.* A tutoring app on the Claude Messages API adopted message threads, the beta feature in which the API keeps a conversation so that later requests send just the new messages. Students who left for a twenty-minute break sometimes came back to an error screen.

*What the logs showed.* The failing requests returned 404, and `error.details.error_code` was `thread_not_found`.

*Cause.* The team had read "deleted no more than 1 hour after last use" as a promise of one hour. That figure is the upper bound by which the API deletes every thread. Threads are best-effort and short-lived, and the number to plan for is expiry 5 minutes after the last response that the API stored. The app had also stopped saving transcripts, so it had nothing to resend.

*A second fault found in testing.* The first fix rebuilt the conversation from shortened messages and a reworded `system` prompt. The reviewers rejected it. After a request is sent, its `system`, `tools` and messages should stay unchanged for the remainder of the conversation. If they change, returning `thinking` blocks to a model with preserved thinking can end in a 400 error.

*Actions.*

1. Save the app's own copy of every conversation, even while a thread exists.
2. Store each response's `content` array as received, along with the `system` and `tools` values that were sent.
3. On a 404 with `thread_not_found`, send the full conversation again and start a new thread.
4. Add a test that waits longer than 5 minutes between turns.